After running a support agent on a tricky ticket, a workshop participant needs something to compare the reply against. The customer-support breakout in Anthropic's agent-sdk-workshop repository supplies that benchmark for its "duplicate charge" edge case, where a past-due customer asks for money back. It shows what a lazy prompt typically yields, what a careful prompt typically yields, and which prompt elements account for the gap. This calibration aid is the T-1050 gold output reference.